**Using slides in vector search and other text-only workflows**

Vector search, or any other workflow that accepts only text, can take in a slide deck after the deck has been written out in words. The result should not be assumed flawless, as the Claude Cookbook rates its own example "far from perfect but it's pretty good". The written version is a text narration, which `claude-sonnet-5-5` generates from the deck's PDF via the Claude API.